All of a hotel-review summarizer's traffic goes through Claude Platform on AWS, so its developer plans to fetch Anthropic's file of qualifying companies the same way.

That route won't work. Requests for the zero data retention (ZDR) eligibility list work only on the Claude API, and a company on a cloud platform sends them from its organization on the Claude API. In the Python SDK, the two calls are `.list()` and `.download()` on `client.beta.user_profiles.eligibility_lists`:

```python
client = anthropic.Anthropic()

page = client.beta.user_profiles.eligibility_lists.list(
    policy="efs_edc_20261119",
    limit=1,
)

file = client.beta.user_profiles.eligibility_lists.download(
    "elst_011CZkZEw1jJdr7oATSiWoB2"
)
```

The string passed to `.download()` is an example of the version `id` that the first call returns. Both requests are in beta and need `platform-efs-attestation-2026-11-05`. The code never mentions that value, because the SDK sends it automatically, as does the CLI.